A design lead at a games studio opens Claude Desktop and is told that its bootstrap configuration couldn't be fetched. She asks Wen, who operates the studio's company sign-in service for Claude, what went wrong.

That service is Claude apps gateway, which applies policies matched to each user. The message in Claude Desktop means that the gateway's `/user/bootstrap` route returned 404. Two situations cause this: the policy that matches the user carries no `desktop` key, or no policy matched the user at all.

Wen has two places to fix it. He can add a `desktop` block to the policy that matches the design lead, or add one to the `match: {}` base layer. The block doesn't need any contents, so this line is enough:

```yaml
desktop: {}
```